A mobile developer got tired of one build command failing under the company's restrictions, so he exempted it in his own Claude Code settings. The administrator, Yusuf, finds out later and wonders how much that one exemption opened up.

The developer used the `excludedCommands` key in the `sandbox` settings. Under a Bash sandboxing policy, where the operating system limits what Claude's shell commands can write and reach, a command matching an `excludedCommands` entry can run unsandboxed. It can then reach the same files, credentials, and hosts as the developer himself.

Who added the entry makes no difference. Administrators can put entries in managed settings, and developers can add their own on top of the managed ones. Yusuf should treat every excluded command, including those he lists himself, as able to run with the developer's full access, and expect that developers may exclude more commands than his policy does.